Microsoft Purview Information Protection labels are read by Anthropic during the beta file checks of Inference hooks, the Claude Enterprise feature that asks an organization's AI security server for allow or deny verdicts. Label reading covers four kinds of file: Word, Excel, PowerPoint, and PDF. Anthropic takes the labels from the file's own bytes. The read does not depend on **Send file content**, the switch that adds the whole file to what the server receives, and works with it on or off.